**If you strip out failures caused by the test harness itself, do Claude Haiku 5.5 subagents catch up with Claude Opus 5.5 alone?**

Only partly. Anthropic's October 2026 coding benchmark on Claude Managed Agents failed an attempt if a safety check stopped it, the platform's safeguard refused a turn, or the evaluation voided it for being unable to confirm its safety checks saw every step. Voids hit only subagent configurations: 72 of 2,010 attempts with the delegation prompt, 57 in one run. That configuration trailed Claude Opus 5.5 alone at `medium` by 4.2 points. Redoing its part of that run gave 3.6 (1.0 to 6.3). Excluding stopped and voided attempts on both sides gave 1.7 fewer (4.4 fewer to 1.1 more). The evaluation's rules explain part of the loss, not all.